**Q: We treat `pause_turn` from Claude as a failure and restart the whole task. Is that right?**

It isn't a failure, and the intended handling is to continue. `pause_turn` is a value of `stop_reason`, the field in each successful Messages API response that explains why Claude stopped generating. It appears when a server-tool loop has reached its iteration limit. To carry on, send the assistant content from that response back in your next request.

This differs from `tool_use`, where Claude is calling a tool and your application runs it and returns a result. With `pause_turn`, the thing you send back is the assistant content itself. If the request has Resumable Messages (beta) enabled, which lets a turn span several requests, follow that feature's steps for `pause_turn` instead.